**A customer's client already sends `anthropic-user-profile-id`. Can our proxy leave it as is?**

No, replace it. On Claude Models on Google Cloud (Google managed), a platform offering Enterprise Frontier Safeguards (EFS, beta) gives each end customer a user profile and sends that profile's ID on every request made for them. The ID starts with `uprof_` and travels in the `anthropic-user-profile-id` header.

If your proxy forwards end customers' headers to Claude, overwrite this header with the profile ID that you stored for that customer. Whatever value arrived from the client shouldn't be passed along. When you call through the Python SDK's `AnthropicVertex` client, the `user_profile_id` parameter of `client.messages.create` is what sets the header.